**Q: After the IRB and the sponsor have been told about an unanticipated problem, does anyone else need a report? And from what point is that timed?**

In the example text of the NIH/FDA protocol template in Anthropic's clinical-trial-protocol skill, all unanticipated problems should also go to three further recipients: appropriate institutional officials (as required by the institution's written reporting procedures), the supporting agency head or designee, and the Office for Human Research Protections (OHRP). This clock starts at the Institutional Review Board's receipt of the investigator's report of the problem, which differs from the earlier deadlines counted from the investigator's awareness. The length is left as `<insert timeline in accordance with policy>`.